The `claude-for-financial-advisors:statement-extract` subagent handles a single file during the prospect-intake skill of Anthropic's Claude for Financial Advisors plugin. Its input is one file path and the name of the prospect, meaning the potential client whose accounts are being reviewed. Its output is that file's accounts as a normalized record. The record comes back with data-quality flags attached and with inferred-vs-read marking already done, which separates figures that were computed or assumed from figures read directly off the file.